**Chunk metadata in `ContextualVectorDB`**

The `metadata` dictionary that `ContextualVectorDB` stores for each chunk has six fields: `doc_id`, `original_uuid`, `chunk_id`, `original_index`, `original_content` and `contextualized_content`. This Python class belongs to the Claude Cookbook guide "Enhancing RAG with Contextual Retrieval" (September 13, 2024). `original_content` holds the unmodified chunk text, while `contextualized_content` holds only the context that Claude generated for it.

```python
"metadata": {
    "doc_id": doc["doc_id"],
    "original_uuid": doc["original_uuid"],
    "chunk_id": chunk["chunk_id"],
    "original_index": chunk["original_index"],
    "original_content": chunk["content"],
    "contextualized_content": contextualized_text,
},
```